**Q: I've been comparing tool names in Backstory's Claude plugin. Am I right that several account tools have an opportunity twin, like status and recent activity?**

Going by the names, yes. The Backstory plugin in the Claude marketplace lists five tools named for opportunities:

- `ask_sales_ai_about_opportunity`
- `get_opportunity_engaged_people`
- `get_opportunity_scorecard`
- `get_opportunity_status`
- `get_recent_opportunity_activity`

Three of these mirror an account tool's name: `ask_sales_ai_about_account`, `get_account_status`, and `get_recent_account_activity`. The other two, for engaged people and scorecards, resemble `get_engaged_people` and `get_scorecard`, whose names mention neither accounts nor opportunities.